**Amira Learning and the Move from Word Recognition to Comprehension**

Amira Learning is a small education company based in North America. Its product, Amira, is an AI-powered reading assessment and personal tutoring technology built with advanced speech recognition for children. Anthropic's customer case study on the company reports that it uses the Claude Platform to power key new features, which help millions of students develop reading comprehension skills and background knowledge through individualized, conversational learning.

For years Amira excelled at teaching foundational word recognition. Comprehension means understanding meaning, making inferences and connecting ideas, and there the product still had room to improve its instruction and tutoring. The same was true of knowledge building through reading. Ran Liu, Chief AI Scientist at Amira, described the turning point this way: "When LLMs emerged, we saw an opportunity to expand our AI capabilities to teach reading comprehension in a dynamic and natural way, just like an expert human tutor would."

Acting on the opportunity offered by large language models (LLMs) meant solving a two-sided problem. The AI had to hold sophisticated educational conversations with students about texts, and it had to keep strict safety standards for young learners. Meeting both demands required joining cutting-edge technology with deep pedagogical expertise.

The case study lists three uses of Claude in Amira's comprehension work. The first is generating comprehension dialogues, in which Amira asks students questions about passages they have read, concentrating on skills aligned with educational and state standards. The second is content analysis, in which texts are examined so that a specific comprehension skill can be matched with an appropriate passage. The third is creating instructional content: questions, hints and response pathways that keep pedagogical rigor while individualizing the experience.